**How `mcp-proxy` is defined in the MCP tunnel Compose file**

`mcp-proxy` gets two command flags and three read-only bind mounts in a Claude Enterprise MCP tunnel deployed with Docker Compose. The mounts cover its config, its server certificate and that certificate's key.

```yaml
    command: ["-config=/etc/mcp-gateway/config.yaml", "-tunnel-domain=${TUNNEL_DOMAIN:?}"]
    volumes:
      - {type: bind, source: ./config/mcp-proxy.yaml, target: /etc/mcp-gateway/config.yaml, read_only: true, bind: {create_host_path: false}}
      - {type: bind, source: ./data/tls.crt, target: /data/tls.crt, read_only: true, bind: {create_host_path: false}}
      - {type: bind, source: ./data/tls.key, target: /data/tls.key, read_only: true, bind: {create_host_path: false}}
```

Don't widen these mounts to more of `data`. The proxy must be unable to read the certificate authority (CA) key or the connect token.